**Q: I pushed managed-settings.json via MDM with our deny rules, then added one small setting in the Claude Enterprise admin console. I expected Claude Code to combine them, but the deny rules seem to be gone. Bug?**

That is the designed behavior. Server-managed settings (from the admin console) and endpoint-managed settings (your MDM-deployed file) occupy the same highest-priority tier and use the same JSON format, but Claude Code does not merge them. The first one to deliver a non-empty configuration wins. Server-managed settings are checked first, so even a single key there makes Claude Code ignore the endpoint-managed settings entirely.

If you keep using the admin console, put your deny rules there too. To see which of the two is active on a machine, run `/status` in Claude Code.